**Claude Security: the project knowledge base**

Each project in Claude Security has a knowledge base, a feature Anthropic announced on October 21, 2026. In it a team can describe how its code is deployed, which security policies apply, and anything a new security engineer on the team would need to know. The added context covers controls that a scanner can't see from the code alone, and it helps Claude Security skip risks the environment already handles.